**Design note: IAM roles when Claude apps gateway uses `assume_role`**

*Context.* Our Claude apps gateway runs on ECS Fargate, following the example AWS deployment, with Amazon Bedrock as the upstream. To attribute spend to individual developers, we set `assume_role` with `session_name: email` on the Bedrock upstream. That feature needs a gateway on Claude Code v2.1.281 or later, plus a second IAM role that holds the Bedrock permissions. The second role could sit in another AWS account; ours stays beside the task role.

*Terraform layout.* Three resources connect the two roles:

- An `aws_iam_role` named `claude-gateway-bedrock-user`, whose trust policy allows `sts:AssumeRole` for `Principal = { AWS = aws_iam_role.task.arn }`, the gateway's task role.
- An `aws_iam_role_policy` that gives the new role the same Bedrock invoke policy as the task role.
- An `aws_iam_role_policy` attached to the task role that allows `sts:AssumeRole` on the new role's ARN.

The second resource reuses the existing policy document:

```hcl
resource "aws_iam_role_policy" "bedrock_user_invoke" {
  role   = aws_iam_role.bedrock_user.id
  policy = aws_iam_role_policy.bedrock_invoke.policy
}
```

*Which role calls Bedrock.* On an upstream with `assume_role`, the assumed role's credentials sign all Bedrock calls. Even `CountTokens`, the free call that the gateway uses for spend metering, goes out under them. The task role needs its own Bedrock policy only for an upstream that has no `assume_role`.

*Adding team billing later.* Per-team attribution uses Bedrock application inference profiles, one per team and model, each tagged with the team under an activated cost allocation tag. Permission to invoke the `application-inference-profile/*` ARNs goes to whichever role signs the upstream's requests, which in this design is `claude-gateway-bedrock-user`.